**Worked Example: One Token, Two Routes**

This example traces a request through the sample Express code in the Authorization Patterns reference of the Zoom plugin for Claude. That code protects two routes with the `requireScopes(requiredScopes)` middleware factory. `GET /api/meetings/:id` uses `requireScopes(['meeting:read'])`, and `POST /api/users/:id/meetings` uses `requireScopes(['user:read', 'meeting:write'])`.

Suppose a caller sends a three-part token whose payload has the `scope` value `user:read meeting:read`.

The middleware first extracts the token with `req.headers.authorization?.replace('Bearer ', '')` and passes it to `getTokenInfo`. That function's Server-to-Server OAuth path decodes a JWT: it splits on `.`, finds three parts, base64-decodes the second one, parses it as JSON, and returns `scope`, `exp` and `aud`. The comparison follows:

```javascript
const tokenScopes = tokenInfo.scope.split(' ');
const missingScopes = requiredScopes.filter(
  scope => !tokenScopes.includes(scope)
);
```

Here `tokenScopes` becomes `['user:read', 'meeting:read']`. On the GET route nothing is missing, so the handler runs. On the POST route the filter leaves `['meeting:write']`, and the caller receives a 403.

That 403 corresponds to step 2 of the reference's four-step validation flow, in which a token lacking the scopes for an operation is refused with a response that lists the required scopes. Having the scopes does not finish the flow. Step 3 asks whether the user has access to the resource and whether the user is an admin, owner or member. Step 4 then calls the Zoom API and handles authorization errors raised at the API level.